Subagents started with the Agent tool in Claude Code's auto mode are checked by the classifier model at three points. Before the subagent starts, the delegated task description is evaluated, so a dangerous-looking task is blocked at spawn time. While it runs, each action follows the same decision order and the same block and allow rules as the parent session, and any `permissionMode` in its frontmatter is ignored. When it finishes, the classifier reviews its work and final report before the parent reads the report, except for agent team teammates.